**Choosing which MCP capability to expose**

What a developer wants to offer decides which Model Context Protocol (MCP) server capability fits. If clients need to read file-like data, for example the contents of a file or the response from an API, the server exposes a Resource. When the language model should be able to call a function, subject to the user's approval, the server defines a Tool. A ready-made template that guides a user through a particular task is a Prompt. These three are the main capability types available to an MCP server.